`ttlMs` and `cacheScope` are the two fields that cacheable results use to give caching hints in the Model Context Protocol (MCP), specification version 2026-07-28. `ttlMs` is the time-to-live: an integer in milliseconds stating how long the client MAY consider the result fresh, analogous to HTTP `Cache-Control: max-age`. `cacheScope` takes the value `"public"` or `"private"` and controls who may cache the response, analogous to HTTP `Cache-Control: public` versus `Cache-Control: private`.